Quillit, the Civicom product that uses Claude for qualitative market research, reduced the time its clients spend writing research reports by up to 80%, according to Anthropic's case study. One passage of the case study words the figure as "over 80%" instead. It calls these time savings the most dramatic benefit that clients have seen since Quillit integrated Claude.